**Q: The agent got an error result containing "this client didn't approve the call". Where does that come from? I'm using Anthropic's sample Python loop for Claude Managed Agents async tools.**

It comes from the last of three gates that a custom tool call with `evaluated_permission` `ask` must pass. The server's echoed `user.tool_confirmation` must say `allow`, the call must have no result yet (not in the `closed` set), and its ID must be in `approved`, the set of calls your own process allowed:

```python
# on the echoed confirmation
if call and event.result == "allow" and call.id not in closed:
    threading.Thread(target=run, args=(call,)).start()

# inside run()
if call.evaluated_permission == "ask" and call.id not in approved:
    raise PermissionError("this client didn't approve the call")
```

You saw that text because an `allow` appeared that your client hadn't recorded. The tool did not run, and the client sent an error result instead.